A translation bureau's codebase has a small function that wraps a brochure PDF for Claude. Now that brochures will go out in bulk overnight, a developer opens a ticket titled "write second wrapper for bulk format".

The ticket can be closed. A PDF inside a Message Batches API request uses the same `document` content block as a regular Messages API call. The block sits in the `content` list of a `user` message, ahead of the `text` block that holds the prompt, which matches the recommended practice of placing PDFs before text. One Python function serves both paths:

```python
def brochure_message(pdf_data, prompt):
    return {
        "role": "user",
        "content": [
            {
                "type": "document",
                "source": {
                    "type": "base64",
                    "media_type": "application/pdf",
                    "data": pdf_data,
                },
            },
            {"type": "text", "text": prompt},
        ],
    }
```

For a single call, the result goes in `messages` on `client.messages.create`. For a batch, it goes in `messages` under an entry's `params`.